**I'm new to this. If my job involves several steps spread over a few different tabs, can Claude in Chrome handle the whole thing? And am I stuck in the browser if I want to keep talking to it afterward?**

Claude in Chrome accepts a multi-step task that spans browser tabs, so the work doesn't have to fit on a single page or into a single step. You also aren't confined to Chrome for the follow-up. According to Anthropic, you can keep the conversation going in the Claude desktop, mobile, and web apps. You could, for example, hand over a task across tabs in Chrome and then continue that conversation in the mobile app.